**Tunnels**, under **Organization settings** in claude.ai, leads to the page of each MCP tunnel in a Claude Enterprise organization. Its address is https://claude.ai/admin-settings/tunnels. An Owner opens a tunnel's page from there, and "Owner" covers two roles: Owner and Primary Owner. Troubleshooting relies on that page for details such as a **Needs certificate** status, or a **Beta** badge that marks a research preview tunnel.